Vulnerability detection and patching that runs entirely within a user's own Claude Code session, with no daemon and no separate process, is what the Claude Security plugin provides. Anthropic also offers this kind of work as a hosted product named Claude Security. The two share a name because the plugin is the in-your-session version of that hosted product.